**Q: Why did Claude Fable 5 do better on open-ended finance analysis at Hebbia?**

Hebbia's testing, described in July 2026, found that Claude Fable 5 reasoned from a wider cross-section of the data and arrived at conclusions the team thought deserved a closer look. Joe Renner, a researcher on Hebbia's applied AI team, attributes that reach to how the model holds a long task together. He points to three behaviors: Claude Fable 5 keeps every part of a request in view, it prompts its own sub-agents and tools so that the right facts come back, and it grounds each claim in the source material rather than inferring it.